The Anthropic git proxy (`--use-anthropic-git-proxy`) is switched off for a Claude Code self-hosted environment's runners in four steps:

1. Remove the flag.
2. Give the runner git credentials.
3. Let the runner reach every git host its sessions use, on port 443 or 22.
4. Restart the runners so they register without the proxy.

Afterwards, start each failed session again. Self-hosted environments are in public beta on Team and Enterprise plans.